**`(output, is_error)`: the shared return shape of both handlers**

`(output, is_error)` is what each tool handler returns in the main loop of Anthropic's Python orchestration mode example for the Claude API (`claude-opus-5-6`). `run_workflow` serves the `Workflow` fan-out tool and `handle_bash_block` serves `bash`. The pair fills one block:

```python
tool_results.append(
    {
        "type": "tool_result",
        "tool_use_id": block.id,
        "content": output,
        "is_error": is_error,
    }
)
```

After every call in a response is handled, the blocks return together through `self.messages.append({"role": "user", "content": tool_results})`. Warning: `handle_bash_block` runs model-written commands on the local machine with no sandbox, so sandboxing should be added for anything beyond local experimentation.